**`anthropic.messages.tool_runner` in a combined OpenTelemetry trace**

`anthropic.messages.tool_runner` is the INTERNAL span that the Claude Python SDK emits around a tool-runner loop, and it nests under a span of your own. Each request in the loop is a CLIENT `anthropic.messages.create` child. With a Console telemetry destination registered (a backend endpoint that receives the Claude API's spans), every CLIENT span gains a SERVER child of the same name, which holds INTERNAL model-request and server-tool spans. SDK and API spans are both in beta, and API spans exist on the Claude API only.

```
weather_question INTERNAL (yours)
└── anthropic.messages.tool_runner INTERNAL (SDK)
    └── anthropic.messages.create CLIENT (SDK)
        └── anthropic.messages.create SERVER (API)
            ├── anthropic.model_request INTERNAL
            ├── anthropic.tool_use web_search INTERNAL
            └── anthropic.model_request INTERNAL
```